**Q: The Grasp plugin for Claude is basically one company search skill, right?**

No. The Claude marketplace listing for the Grasp plugin shows six skills under "What's included", and looking up a single company is only one of them. The six are:

- `company-lookup`, for resolving, validating or analyzing one specific company
- `competitive-mapping`, for a competitive map of a market
- `creating-tables`, for building or importing long lists of companies, buyers or deals
- `finding-contacts`, for person-level outreach contacts
- `monitoring`, for Grasp company monitors and monitored values
- `screening-and-shortlisting`, for narrowing tables into qualified, ranked or top-N outputs

Each skill comes with its own description of when it applies, so a request about one named company and a request for a ranked shortlist fall to different skills.